**The `error` event of the Zoom Cobrowse SDK**

`error` is a Zoom Cobrowse SDK event that passes an error object to its callback. The object's `error.code` field is the error code, and its `error.message` field is the error description. The Cobrowse SDK API reference in the Zoom plugin, a partner-built plugin in Anthropic's `knowledge-work-plugins` repository, registers the handler on the initialized SDK object `cobrowse` like this:

```javascript
cobrowse.on('error', (error) => {
  // error.code - Error code
  // error.message - Error description
});
```